# Decision guide: animating with `Raster` or `Client` in a Claude Code mod

A Claude Code mod draws interface by returning elements from its `ui.render` hook. Two elements suit content that moves.

## Choose `Raster` for a grid of characters in the terminal

`Raster` exists only in the terminal. Its props are `key`, `columns`, `rows`, and `cells`. The `cells` value is one base64 string holding three numbers for every cell: the code point of the character, its color, and its background color. It fits only when each character is one cell wide.

To change a grid that's already showing, call `$.ui.blit`:

```javascript
$.ui.blit({ requestId: 'heat', key: 'grid', columns: 3, rows: 2, cells: newCells })
```

Here `heat` is the pane's `id`, `grid` is the `Raster`'s `key`, the size equals the original, and `newCells` is the freshly packed string. Claude Code repaints that element alone and doesn't rerun your `ui.render` hook.

## Choose `Client` for pointer input or the Desktop app

`Client` is a region drawn by a second file of yours, meant for animation and pointer input, and it works in the terminal and the Desktop app. That file gets no mods API. It posts data, which reaches your hooks as a `ui.message` event.

Plan for that file to fail. The terminal then shows a dimmed line in the region's place, for example `my-mod: Client client/spinner.js: boom`, while everything else in the drawing remains. On Claude Code v2.1.289 or later, your mod can handle the `ui.fault` event, and Claude Code then draws the render site, such as the pane, once more.